In the Compliance API's daily Security posture check, which compares stored Activity Feed activities with the endpoint's results, some mismatches produce a stand-in record that stops further flags on a security control while it stays unresolved. Three events end it: the arrival of a newer activity, the attestation appearing in the response, or two consecutive runs that land on another row of the decision table. The control is the record's whole key, with no `attested_at` in it. Placeholders for rows 9, 11, and 15 work this way.